A head of engineering at a large insurer has seen her developers write code much faster with AI, yet releases still wait on the same reviews and committees. She wonders whether the rest of the process can change without people losing control of decisions. Louis Claxton addresses this at the close of "The AI-native SDLC playbook" (August 21, 2026). The SDLC, or software development lifecycle, is the process that takes software from idea to production. Claxton argues that models and harnesses have become more advanced, which lets organizations transform that entire lifecycle, going beyond how they produce code. He adds that the transformation keeps human judgement central and considers the governance and regulation requirements of large enterprise organizations. His summary line is: "The loop keeps running. Human judgement stays above it."